**I figured Claude would prompt me before touching anything in my Gmail, including reading it. Is that right?**

Not for reading. Once Gmail is connected, Claude's default is to search and read your email without asking.

Changes, such as sending a message, moving it to Trash, or marking it as spam, depend on your settings. To approve each one yourself, check three places before you request a change:

* **Permission mode** in the message box, if you have it: select **Manual**.
* **Tool permissions** for the Gmail connector: tools that make changes start at **Needs approval**, while **Always allow** lets Claude use a tool without asking.
* **Scheduled tasks**: each has its own approval mode, so set tasks that use Gmail to **Manual**.